# Loud Failures and Quiet Ones in Claude Managed Agents Sessions

Some problems in a Claude Managed Agents session (one run of a hosted agent) return an error immediately, while others surface late or produce only silence. Runtime code has to be arranged around that difference.

The usual sequence for conversational and Outcome shapes is short. Read the agent and environment IDs from config or env, then make this call, shown in Python SDK form:

```python
sessions.create(agent=AGENT_ID, environment_id=ENV_ID,
                async_tools={"type": "enabled"},
                resources=[...], vault_ids=[...])
```

Next, open the event stream, send the kickoff, and loop until `session.status_terminated`, or `session.status_idle` with a `stop_reason` other than `requires_action`.

| Problem | When it shows |
|---|---|
| `limited` networking blocks an MCP server host of the agent | At `sessions.create()`, as a 400 |
| Wrong credential | On first use only |
| Blocked host reached only from the sandbox at run time | On first use only |
| Paused tool call (`evaluated_permission: ask`) in a scheduled session | The call waits indefinitely |

**For first-use failures**, force the first use early. If the job depends on MCP servers, credentials or locked-down hosts, send one inexpensive probe turn asking the agent to confirm it can reach the service and list one or two items without beginning the task. Check the reply, then send the real kickoff. Jobs with no external dependencies can skip this.

**For silent waits**, the cause is that nobody streams a scheduled session. A handler for the `session.status_idled` webhook, whose URL the user registers in Console, should list the session's events and reply to each paused call with `user.tool_confirmation`. The default reply is a denial unless the user has given a rule. Async tools can mean the webhook never comes, so also list the events of `running` sessions on a timer, answering each call a single time.